Organization isolation is a storage rule of prompt caching on Claude Platform. Prompt caching lets the Claude API resume from a prompt prefix that an earlier request stored, and organization isolation limits who can reuse that stored prefix. Different organizations never share caches. The rule holds even when two organizations send prompts that are identical, so a cache entry written by one organization cannot give a cache hit to another.